Turning on prompt caching can raise a bill when the cached prefix never repeats. In a 20-issue triage job on Claude Sonnet 5 with the 5-minute cache, run by Anthropic on August 18, 2026, the average run cost $4.24 USD, more than the job cost with no caching, and the `usage` fields showed no cache reads at all. A later re-run gave $4.28 USD. The cause was a changing 25-token status line at the start of the system prompt.